**Q: A user just messaged me saying "Excel broke while Claude was working." Where do I even start? What should I ask them?**

Ask for the time first. When you investigate an Office crash or hang during a Claude for M365 session, the time of the problem is the key to every other record, because you use it to find the matching entries in the Windows logs, the Office log, and your traces.

Get three things from the user:

1. The time the problem happened.
2. Which Office app they were using.
3. Whether Office closed or stopped responding.

Then have them open the Claude pane, select More options, and select Download Transcript, so you can see what Claude was doing when the trouble began.